**"is another spelling of … a reserved marketplace name" when adding a marketplace**

Claude Code gives this error when you add a plugin marketplace whose name isn't itself reserved but counts as another spelling of a reserved name. The add is refused, as in this example:

```text
Failed to add marketplace: "claude.code.plugins" is another spelling of "claude-code-plugins", a reserved marketplace name.
```

Rename the marketplace to something that doesn't spell a reserved name, then add it again.